**Trace: following one comment through `moderate_message_with_definitions` (Claude Python SDK)**

A comment enters Anthropic's example function along with `unsafe_category_definitions`, a dict of category names and their definitions. The simpler `moderate_message` would have received a plain `unsafe_categories` collection at this point.

**Stage 1, flattening the dict.** Every pair becomes a `category: definition` entry, so Claude gets names and definitions alike:

```python
unsafe_category_str = "\n".join(
    f"{category}: {definition}"
    for category, definition in unsafe_category_definitions.items()
)
```

**Stage 2, assembling `assessment_prompt`.** Its first sentence is "Determine whether the following message warrants moderation, based on the unsafe categories outlined below." The comment follows inside `<message>` tags. Next comes the heading "Unsafe Categories and Their Definitions:" with the flattened string inside `<categories>` tags, then a reminder to remember every category and definition, and finally the JSON format for the reply.

**Stage 3, the call.** The whole prompt is a single user message. The example picks a Haiku model to keep costs lower. Here `client` is the SDK client:

```python
response = client.messages.create(
    model="claude-haiku-4-5-20251001",
    max_tokens=200,
    messages=[{"role": "user", "content": assessment_prompt}],
)
```

**Stage 4, decoding.** The prompt demanded ONLY a JSON object, without markdown formatting or code fences, so the first text block is handed straight to the parser:

```python
text_block = next(block for block in response.content if block.type == "text")
assessment = json.loads(text_block.text)
```

The object has a Boolean `violation` that says whether to moderate, a `categories` list, and an `explanation` that is requested only when something was violated.

**Stage 5, the return.** The caller receives `contains_violation, violated_categories, explanation`. For a clean comment, the second value is `[]` and the third is `None`.